# Device version and drug version of protocol subsection 6.1 compared

Step 3 of Anthropic's clinical-trial-protocol skill (anthropics/healthcare repository) aims for about 1,000 lines in Section 6, Study Intervention, depending on how complex the intervention is. Subsection 6.1, Study Intervention(s) Administration, is allotted 300 lines and has one version for devices and another for drugs and biologics.

| Topic | Device version | Drug/biologic version |
|---|---|---|
| Name | Device name | Generic name, trade name if applicable |
| Maker | Manufacturer and location | Manufacturer and location |
| Class | FDA Class I/II/III with product code | Not listed |
| Marketed status | K-number and clearance date (510(k) cleared), DEN-number and classification date (De Novo), or P-number and approval date (PMA approved) | Approved indications and approval date |
| Investigational status | IDE application status, IDE number if applicable | IND application status, IND number if known |

IDE is the skill's pathway for devices, and IND is its pathway for drugs.

The two versions explain how the intervention works in different ways. A device description separates the principle of operation, meaning how the device works technically, from the mechanism of action, meaning how it achieves its clinical effect. It also records physical characteristics, every material in contact with tissue or blood, components and their functions, and, if applicable, the power source and the software or firmware version and functions.

For a drug, the mechanism of action is a chain. It starts at the biological target (receptor, enzyme, pathway, cell type) and the drug-target interaction (agonist, antagonist, inhibitor), passes through downstream cellular effects and tissue-level effects, and ends at clinical effects. The text then ties the mechanism to the disease's pathophysiology and cites preclinical and clinical data.